**I'm writing a pre-upload lint for our plugin repo. What should it look for inside `.md` files?**

Check two things, since either makes a non-`remote` version `privileged` in the Claude Enterprise Plugins API's `reach` field (how far a version extends on members' machines and beyond).

First, `allowed-tools` in frontmatter, which pre-approves tools. Scan every Markdown file, not only skills and commands. The value is ignored when it's empty or names nothing beyond `AskUserQuestion`, `TodoWrite` and `ToolSearch`.

Second, shell-command syntax below the frontmatter of a skill or command. Text that an argument or a plugin option can turn into a shell command counts as well. Claude Code can execute such a command before sending the text to Claude, and it runs where the member's session runs, possibly the member's own computer.